Someone who wants to write a performance review, organize one-on-one meetings, send out a pulse survey or gather feedback in Windmill while staying inside a Claude conversation can do so through a Claude marketplace listing. Those four activities are the ones it names up front, and all of them run against Windmill without the user switching away from Claude. The listing is called Windmill HR, and its address is claude.com/marketplace/plugins/windmill-hr.